**Where a tool's name and parameters come from when you pass a Java class**

A Claude API tool named `get_weather` can be defined in Java simply by writing a class. The Anthropic Java SDK inspects the class structure: it takes the parameters from the fields and forms the tool name by snake-casing the class name, so `GetWeather` becomes `get_weather`.

```java
static class GetWeather {
    public String location;
}
```

This automatic derivation works from an arbitrary Java class, and `MessageCreateParams.Builder.addTool(Class<T>)` adds such a class to the message parameters as a tool.